**Q: My first session in the claude-quickstarts docker-memory demo finished and its container is gone. How can I convince myself that the agent really kept what I told it?**

Create a second session with the same `ant beta:sessions create` command and the same memory store, changing the message to `text: 'What do you know about my preferences?'`. A fresh container downloads the store and the agent answers from it, which proves the memory outlived the first container. You can also look directly at what the server holds, with `$store` set to the store's ID from `claude-lock.json`:

```sh
ant beta:memory-stores:memories list --memory-store-id "$store" --view full
```